**One identifying value for AWS and Google Cloud, three for Azure**

How many values must an administrator gather to add a customer-managed encryption key (CMEK) to Claude Platform with the Admin API? For AWS KMS a single value is enough, the key ARN, sent as `kms_arn`. Google Cloud KMS also takes one, the full key resource name, sent as `key_name`. Azure Key Vault takes three: `vault_uri`, `key_name`, and `tenant_id`. These fields sit next to `type` in the `provider_config` object, shown here in Python for the three-value case.

```python
provider_config={
    "type": "azure",
    "vault_uri": "https://<your-vault-name>.vault.azure.net/",
    "key_name": "<your-key-name>",
    "tenant_id": "<your-tenant-id>",
}
```